**What's the npm package name for calling the Claude API? And will it work with our older TypeScript compiler? We're on 4.9.**

The package is `@anthropic-ai/sdk`, the Anthropic TypeScript SDK. Add it to your project with:

```bash
npm install @anthropic-ai/sdk
```

Your compiler is the part that needs attention. The SDK supports TypeScript 5.0 or later, so 4.9 falls just below the supported range and should be upgraded to 5.0 or newer. The library isn't limited to TypeScript codebases: it gives both TypeScript and JavaScript code access to the Claude API, so any plain JavaScript files in the same repository can call Claude through this one package.